# Questions from a front-end developer about MCP in Claude Code

**Our designs are in Figma. Can Claude Code work with them?**
Yes, through an MCP server. MCP stands for Model Context Protocol, and Claude Code includes a built-in MCP client that connects to such servers to expand what it can do. The server for this need is `figma-context-mcp`, which exposes Figma designs to Claude.

**I also want Claude to try things out in a browser. Is that the same server?**
That is a separate one. `playwright-mcp` gives Claude browser automation capabilities, intended for testing and troubleshooting.

**Do I have to pick between the two?**
No. Multiple MCP servers can be combined in Claude Code, and matching the combination to your own development needs is how you build a custom workflow. A front-end developer could connect `figma-context-mcp` so that Claude sees the design and `playwright-mcp` so that Claude can test in a browser.

**What does a larger combination look like?**
One example setup has a Sentry server that fetches production error details, a Jira server that reads ticket requirements and a Slack server that notifies the team when work is complete.

**We rely on an internal tool that none of these servers covers. What then?**
Custom servers for your specific tools and processes can be part of the same Claude Code workflow.

**How do I decide what else to connect?**
List the external services and tools that you use regularly. There is likely an MCP server that can integrate them with Claude Code.